A developer building an always-on chat moderation worker on an Azure VM has sketched a helper class. It would get a token from Azure, swap it for Claude API access, track expiry and repeat.

The sketch has the Workload Identity Federation flow right. At runtime the workload fetches its Microsoft Entra token, exchanges it at `POST /v1/oauth/token`, and calls Claude with the access token that comes back.

Most of the helper can be dropped, because the Anthropic SDK runs the exchange and refresh loop once it receives an identity token option. In Python that option is `identity_token_provider`, an argument of `WorkloadIdentityCredentials`, and the developer passes it a function that returns the Entra token string. Where an SDK's option takes a token provider like this, the SDK calls the provider again on every refresh. The developer writes only the code that fetches the Entra token.